**From a Foundry hostname to the server setting**

A Microsoft Foundry resource has a hostname of the form `<resource>.services.ai.azure.com`, and its leading part is the resource name. In `my-resource.services.ai.azure.com`, that name is `my-resource`. To have a self-hosted Claude Managed Agents server send its model calls to this resource, set `inference.provider` to `foundry` and enter `my-resource` as the value of `inference.foundry.resource`.